`joinSession` is the call that brings a Flutter app into a Zoom Video SDK session in the lifecycle recommended by the Zoom plugin, a partner-built Claude plugin in Anthropic's knowledge-work-plugins GitHub repository. The join uses a signed token, and the call takes a `joinConfig` argument:

```text
joinSession(joinConfig)
```

Joining is step three of six. It follows SDK initialization and listener registration and comes before the audio, video and share flows start.